A resuming request in Resumable Messages (beta, Claude Messages API) is the request that sends a resumption token to continue a stopped turn. Besides the blocks it appends and the token itself, it is allowed to alter only the following:

- `max_tokens`
- `stream`
- `server_timeout_minutes`
- `service_tier`
- `thread`
- `cache_control`, except for the top-level value on a thread continue request
- the `thinking.block_binding` setting
- the authorization tokens in `mcp_servers`